**`bundles.domains.create` for Claude Tag (Anthropic TypeScript SDK, beta)**

`client.beta.organization.claudeTag.bundles.domains.create` adds a new domain to a Claude Tag bundle. Its first argument, `bundleID`, identifies the bundle, and an object of parameters follows. The call issues POST /v1/organizations/claude_tag/bundles/{bundle_id}/domains and gives back a `BetaClaudeTagBundleDomain`. The method is part of the SDK's beta namespace.

```ts
// POST /v1/organizations/claude_tag/bundles/{bundle_id}/domains
// -> BetaClaudeTagBundleDomain
client.beta.organization.claudeTag.bundles.domains.create(bundleID, { ...params })
```